Episode outlines for a podcast network live in Claude Docs, one tab per segment, and producers leave feedback as comments. A developer plans a season archive and promises the producers that their notes will come along.

That promise needs trimming. The Compliance API, available to Claude Enterprise organizations, downloads a document's current text through a capability that is in beta:

```
GET /v1/compliance/apps/code/artifacts/{artifact_id}/content?multi_file_format=zip
```

What comes back is a ZIP archive with one Word (.docx) file for each tab that holds text. An outline with five written segments therefore unpacks into five files. Three things are absent from the archive: comments, files uploaded to the document, and edit history. The producers' feedback, any uploaded reference material and earlier wordings won't appear. The `artifact_id` comes from List code artifacts, where these documents carry `artifact_type` `claude_docs`.